**Cleaning up a tool entry for `computer_toolset_20260801`**

`computer_toolset_20260801` is the toolset version of Claude's computer use tool, and it accepts fewer settings than the versions before it. During a migration, delete five leftovers from the entry in `tools`: `name`, `display_width_px`, `display_height_px`, `display_number` and `enable_zoom`. Each of them belongs to an earlier tool version. The Claude API does not ignore them: one is enough for the request to come back with an `invalid_request_error`. After the cleanup, an entry with no optional settings looks like this:

```json
{ "type": "computer_toolset_20260801" }
```